Status normally comes on request: someone asks in the Slack channel and Claude answers from the open incident records. Teams that also want a single standing page covering deploy lag, merge-queue stats, build health and open incidents can opt in, without getting a fast-polling agent that re-investigates and posts every cycle. A cycle quits early unless a report is due, which happens hourly in quiet periods and more often while a page-severity incident is open. The feature is the `weather` skill and routine in Anthropic's On-Call Kit.